**Q: New to Claude here. How do I get my Excel model in front of it? Should I describe the formulas in my message?**

Upload the spreadsheet itself. With the actual file, such as an XLSX workbook, Claude can read the formulas and trace cell references directly. There are two ways to attach it. You can click the (+) button in the chat bar and browse your files, or you can drag and drop the file into the chat box area. Any additional data files you want analyzed can go in alongside it. If you also want Claude to return an extended version with working formulas, make sure file creation is enabled in settings.